**Do I need to base64-encode files myself before referencing them in a hillclimb attachment?**

You don't have to. The `ref` field of an `Attachment` in the hillclimb state schema (v2) accepts three forms: a path relative to the flow root, a `data:` URI, or a URL. With a path, the build handles the encoding, since files under 2 MB are inlined as `data:` at build time.

```json
[
  { "ref": "inputs/page1.png" },
  { "kind": "url", "ref": "https://example.com/spec" }
]
```

Size is the catch. A path to a larger file is not inlined and becomes a download chip in the report. If reviewers should see a path-referenced image directly in `report.html`, keep the file under 2 MB.